**On my personal machine Claude Code offered to install the Chrome extension. On my work laptop that prompt never shows. Bug?**

It may be your organization's configuration. Claude Code normally shows the "Claude wants to use your browser" install prompt when Claude needs a browser and the Claude in Chrome extension isn't detected. It skips that prompt if your organization does either of two things with its MCP (Model Context Protocol) server controls:

- It blocks the `claude-in-chrome` MCP server using the `deniedMcpServers` managed setting.
- It deploys a `managed-mcp.json` file and doesn't allow Claude in Chrome alongside the managed set of servers.

Either one is enough to suppress the prompt. Choosing **Don't ask again** in an earlier session also stops it, so rule that out as well.